**Why is my second request's input count so much higher than the text I can see? I'm on Claude Opus 5.5.**

Hidden thinking is a likely contributor. Claude Opus 5.5 keeps thinking blocks from earlier turns by default, and a kept block counts at the length of the full thinking, even when its `thinking` text is empty. Adding up the visible text therefore undercounts. In one example on Claude Opus 5.5, the first request had 64 input tokens and 505 output tokens, of which 163 were hidden thinking. The follow-up request had 583 input tokens. To get a conversation's size before sending it to the Claude API, use token counting.